The tool call limit of a self-hosted worker in Claude Managed Agents (beta) is 325 seconds in the Python and Go SDKs. For wrapped MCP servers it works as a backstop, a last-resort limit. When the MCP client carries no timeout and a call to the server hangs, the tool call limit is what finally turns that call into an error tool result. The TypeScript SDK uses another backstop for this case, the MCP SDK's default request timeout of about a minute.